**Q: Which of my per-user toolchains can sandboxed commands run under Anthropic Sandbox Runtime on Windows? I have Node, Rust, Go and conda in my profile.**

The profile grant in srt's Windows support (alpha) gives the sandbox group read and execute access, never write, to listed tool directories. They include `%LOCALAPPDATA%\Programs`, `%LOCALAPPDATA%\Microsoft\WinGet`, `%APPDATA%\npm` and `%LOCALAPPDATA%\pnpm`, plus the Node version managers in `%APPDATA%\nvm`, `%APPDATA%\fnm`, `%LOCALAPPDATA%\fnm_multishells` and `%LOCALAPPDATA%\Volta`. The list also holds `%LOCALAPPDATA%\Microsoft\dotnet` and, directly under `%USERPROFILE%`, `go`, `.dotnet`, `.bun`, `.deno`, `.jdks`, `pipx`, `miniconda3`, `anaconda3`, `.nuget`, `.rustup` and `.cargo`. One exception concerns Rust: cargo's shims, registry and config are readable, but its `credentials` and `credentials.toml` files stay denied.